**Do I have to paste my rubric into every request?**

We're moving a Claude Managed Agents Outcome from a notebook to production, and several sessions share one grading rubric. Is an inline string the only option?

No. The `rubric` field of the `user.define_outcome` event, part of the Managed Agents beta, takes either inline text or a file reference. Inline text is fine for a notebook:

```python
"rubric": {"type": "text", "content": RUBRIC}
```

For production, upload the rubric once through the Files API and pass the file's ID:

```python
"rubric": {"type": "file", "file_id": rubric_file_id}
```

In these Python snippets, `RUBRIC` is the rubric string and `rubric_file_id` is the ID of your uploaded file. The file form makes the rubric reusable across sessions and lets your team review it like code. In both forms, the rubric is what the grader agent checks the writer's artifact against.